Signing in with `ant auth login` leaves a stored access token that the Anthropic Ruby SDK uses but never renews on its own. When that token expires, Claude API requests from the application fail with an authentication error. Renewal is done from the command line:

```bash
ant auth print-credentials --access-token > /dev/null
```

The application can keep running, because the SDK reads the new token the next time it sends a request.